During a design review for a solar-panel monitoring service, one question stalls the meeting: should the Go backend that investigates low-output alerts also be the place where the Claude assistant's instructions get changed?

The recommended Claude Managed Agents setup divides the work in two. The control plane means creating and updating agents and environments, and the Anthropic CLI owns it: the definitions live in version-controlled files that `ant apply` syncs. The data plane means running sessions, and application code owns it: the backend calls `client.Beta.Sessions.New` with the agent ID it has stored.

For the solar team, rewording the diagnostic prompt is a file edit followed by `ant apply`. Handling an alert at noon is a new session with the saved ID. The alert handler never calls `client.Beta.Agents.New`; if the team must provision programmatically, that call goes in setup.